**Parts of a Claude Platform on AWS workspace ARN**

A workspace ARN identifies one Claude Platform on AWS workspace in an AWS IAM policy that grants or denies access to it. Three placeholders are filled in: the region, the AWS account ID, and the `wrkspc_`-prefixed workspace ID.

```text
arn:aws:aws-external-anthropic:{region}:{account-id}:workspace/{workspace-id}
arn:aws:aws-external-anthropic:us-west-2:123456789012:workspace/wrkspc_01AbCdEf23GhIj
```

The first line is the template and the second a completed example. Workspaces serve as the primary IAM resource for the platform.